MCP prompts, the user-invoked instruction templates that Model Context Protocol servers provide, typically reach users through a few familiar interface patterns. With slash commands, typing "/" shows the available prompts, such as /plan-vacation. Command palettes make prompts searchable. Dedicated UI buttons suit prompts that are used frequently, and context menus suggest prompts that are relevant. These are common patterns, and implementers remain free to design an interface that fits their application.